**In what order do plugin lists come back? I only want the most recently added marketplace and don't want to fetch everything.**

Every list endpoint in the Plugins API, which is available to Claude Enterprise organizations, returns its rows newest first. The latest marketplace is therefore the first row, and you can request a single row because `limit` has a minimum of 1:

```
GET /v1/organizations/plugin_marketplaces?limit=1
```

When you leave `limit` out, it defaults to 20. The ceiling depends on what you are listing. Plugin versions and marketplaces go up to 1,000 rows per request, while plugins, installation settings, and shares go up to 100.